Failure modes that lead to confidently wrong growth advice are collected in `reference/gotchas.md`. The exact structure of the finished report is in `reference/output_template.md`, the cutoffs that give each of five views its status are in `reference/thresholds.md`, and the mapping from connector to metric, fallbacks included, is in `reference/data_sources.md`. Together these four files support growth-pulse, the skill in Anthropic's Small Business plugin that checks whether an owner's sales and marketing are working.